A consultant asks whether the reporting tool she uses could export to PDF, and when. The agent wants to show that the idea was heard without promising a date he does not control.

The Feature Request auto-response template in the ticket-triage skill of Anthropic's customer-support plugin fits this reply. It acknowledges the value of the capability, says the request has been documented and shared with the product team, explicitly declines to commit to a specific timeline, and suggests an alternative if one exists:

```
Thank you for this suggestion — I can see why [capability]
would be valuable for your workflow.

I've documented this and shared it with our product team.
While I can't commit to a specific timeline, your feedback
directly informs our roadmap priorities.

[If alternative exists: "In the meantime, you might find
[alternative] helpful for achieving something similar."]
```

For this ticket, `[capability]` becomes PDF export.